**`stop_reason` as a guide after a failed check**

The `stop_reason` field of a Claude Messages API response tells your code what to do when the response text fails its validation, for instance when a multiple-choice reply isn't `A`, `B` or `C`.

* `max_tokens`: The response might have no `text` block. Raise the `max_tokens` limit and send the request again.
* `refusal`: Claude declined to respond. The request can be retried on another model.
* Any other value: Send the request again or report the failure.